**Where chunk embeddings are kept in a RAG system**

After an embedding model has converted each text chunk of a document into a list of numbers, those lists need a home where they can be saved, compared with one another and searched. A retrieval-augmented generation (RAG) pipeline that supplies context to Claude uses a specialized kind of database optimized for exactly those three tasks on long lists of numbers. Claude Academy's "Building with the Claude API" course identifies it as a vector database, and the chunk embeddings stay there until a user's query arrives.